**Which terminals make status line links clickable?**

*I print links in my Claude Code status line, but in Terminal.app I can't click them. A teammate says links work in any terminal. Who's right?*

They don't work everywhere. Clickable links in the status line use OSC 8, an escape sequence for hyperlinks, and the terminal has to support it. iTerm2, Kitty and WezTerm do. Terminal.app does not support clickable links, so you would need a different terminal.

A supporting terminal isn't the only factor. SSH and tmux sessions may strip OSC sequences depending on their configuration, so a link can stop working inside either of them. Clickability also depends on whether Claude Code detects hyperlink support in your terminal and on how your script prints the sequence.